**Do I need to approve new versions of my Claude plugins? I've never seen an update prompt and I'm worried mine are stale.**

No prompt is expected. Plugins you got from a marketplace or from Anthropic's directory update from their source. Once a new version syncs from that source, it reaches your Claude account automatically, and there is nothing for you to accept.

Claude Science plugins carry a caveat. When an update to one of them adds a website, you still receive the update, but the new site may not work until it's allowed. If a Claude Science plugin fails on a newly added site after updating, check whether that site has been allowed.